**Q: I'm new to Notion automation. I'd like to tuck a notes page underneath an existing project page, and maybe put a little database in there too. How do I say where they go?**

Use a `page_id` parent, the type that the Notion API reference in the notion-api skill (Anthropic's claude-tag-plugins repository) gives for a sub-page or an inline database. The `parent` field records what an object sits under, and here it names your project page:

```json
{"type": "page_id", "page_id": "..."}
```

For the notes page, send it as `parent` to `POST /pages`. For the database, `POST /databases` takes `{parent:{page_id}, title, initial_data_source:{properties}}`. The reference says a parent is set once, at creation, so check the page ID first.